**A non-GKE cluster and two objects to leave alone**

A manufacturer runs a maintenance-scheduling agent with self-hosted Claude Managed Agents on its own Kubernetes cluster, which isn't GKE. After pausing a misbehaving session's agent, an operator is tempted to delete every object tied to that session.

That would cost the files, since the `/workspace` volume goes with the `sandboxclaim` and `sandbox` objects. Only the pod should be deleted. Outside GKE, the lookup begins from the session's claim:

```bash
SANDBOX=$(kubectl -n cma get sandboxclaims \
  -l anthropic.com/session-id=sesn_local_011CZkZAtmR3yMPDzynEDxu7 \
  -o jsonpath='{.items[*].status.sandbox.name}')
POD=$(kubectl -n cma get sandbox "${SANDBOX:?}" \
  -o jsonpath='{.metadata.annotations.agents\.x-k8s\.io/pod-name}')
kubectl -n cma delete pod "${POD:-${SANDBOX:?}}" --grace-period=1
```

The claim's status gives the sandbox's name. The sandbox's `agents.x-k8s.io/pod-name` annotation supplies the pod's name where the two differ, and otherwise the sandbox's name is used. The operator swaps in the real session ID before running the commands.